# How to build a permission prompt with `canUseTool` in the TypeScript Claude Agent SDK

A host is the application that runs a Claude Code session through the SDK, and `canUseTool` is the callback where the host decides whether a tool call may proceed. Releases 0.3.268 to 0.3.274 changed what reaches that callback.

**1. Check where an MCP tool comes from.** Version 0.3.274 added `mcpServer: {name, source}` to the `canUseTool` options so that a host can key trust on the source:

```ts
// `options` is the options object that canUseTool receives
const fromSdkServer = options.mcpServer?.source === "sdk";
```

The same release added `mcp_server` to tool hook inputs and `source` to MCP server status rows.

**2. Follow the two prompt hints.** Version 0.3.268 added two optional hints to the options. When `defaultToNo` is present, open the prompt on its decline option. When `suppressAlwaysAllowRule` is present, offer no persistent "always allow" choice.

**3. Expect writes from plan mode.** Version 0.3.269 changed plan mode to route writes through `canUseTool` even when `allowDangerouslySkipPermissions` is set. After that change the flag only enables a later switch to `bypassPermissions`, so the callback has to answer plan-mode writes.

**4. Look for requests that are already waiting.** Version 0.3.268 changed the `initialize` success response to always include `pending_permission_requests`. An empty value means that nothing is pending, and a client can tell that case apart from an older CLI.